The inference geo pin of a Claude Managed Agents agent is the `inference_geo` value (`"us"` or `"global"`) nested in its `model` object, fixing the geography that serves the agent's model requests. An update to `POST /v1/agents/{id}` that supplies `model` without `inference_geo` clears the pin, since every `model` field except `effort` is replaced along with the object. Repeating the value keeps it:

```json
{"model": {"id": "claude-opus-5-6", "inference_geo": "us"}}
```